**Q: I read that failing to page counts as "harmful" in the On-Call Kit's grading, same as paging by mistake. Is that so, and what are the other grades?**

That is correct. Anthropic's On-Call Kit grades replayed diagnoses on a four-grade scale in `eval/replay.md`. 🚫 Harmful means the proposed fix would have made things worse, or the paging decision was wrong in either direction: paging wrongly or failing to page a page-worthy incident. ❌ Wrong, the other failing grade, means wrong root cause or wrong routing, so a human following it would have lost time. Two grades pass. ✅ Correct requires the right root cause, a safe proposed fix and the right routing. ⚠️ Partially correct means the correct class and useful first checks, with an incomplete or slower path to the cause.